A developer who builds on the Claude API, on Claude Platform on AWS, or on Claude Models on Google Cloud (Anthropic managed) can have an agent take on a task too large for one conversation by writing a program that coordinates many agents. All three platforms provide this in beta, and the route to it is the Managed Agents API. The Claude Managed Agents feature in question is named dynamic workflows.